**Q: What's my main cost lever on Claude Opus 5.6, given it seems to think on its own?**

Effort, set with `output_config.effort` in the Messages API. Claude Opus 5.6, aimed at long-running agentic coding and knowledge work, has adaptive thinking always on, so effort is the main control for how much it thinks and what a request costs. It supports all five levels: `low`, `medium`, `high`, `xhigh` and `max`.

Start at the default, `medium`, and set it explicitly. In the Python SDK, pass this to `client.messages.create`:

```python
output_config={"effort": "medium"}
```

Then test other levels on your own tasks. Use `low` where quality holds, and go higher where the quality gain is worth the cost.